A game studio is writing an agent that play-tests levels by clicking through them for long stretches. The developer wants the quick model driving the game to ask a more capable model for a strategy when needed, and is listing everything the HTTP request must carry.

The advisor tool provides this: an executor model doing the work consults an advisor model mid-generation and continues with its guidance. On the Messages API, the request needs two pieces. One is a tool of type `advisor_20260301` in `tools`, together with the advisor model. The other is a beta header, required because the advisor tool is in beta. Its value is:

```text
advisor-tool-2026-03-01
```

The two strings share a date but are written differently. The tool type uses an underscore and `20260301`, while the required beta header uses hyphens and `2026-03-01`, so the developer should copy each one exactly.